A museum's exhibit-builder agent writes long wall texts through a custom `save_panel` tool, and curators watch the words appear as Claude produces the tool's input. On Claude Haiku 4.5, the developer got that live view by sending the `fine-grained-tool-streaming-2025-05-14` beta header. After the move to Claude Sonnet 5.6, she gave the agent a browser use toolset for checking collection pages, and requests began failing with a 400 error.

The header is the cause: with a computer use or browser use toolset, it returns a 400 error. Code moving to Claude Sonnet 5.6 from Claude Sonnet 4.5, Claude Sonnet 4, or Claude Haiku 4.5 should stop sending it. The replacement is a setting on the tool itself. Put `eager_input_streaming: true` on each user-defined tool that needs it, which here means `save_panel`.